**I'm new to agent teams in Claude Code. My lead session showed `Only a teammate can approve a shutdown request`. Is my researcher teammate stuck running now?**

Maybe not, so look before you act. The refusal itself shut nothing down, but it goes back to Claude with the instruction to send a `shutdown_request` message instead, and the turn continues. The teammate may have shut down since. In an interactive lead session, a line of the form `<name> has shut down.` appears once the teammate approves a shutdown request.

If the teammate is still running, type a request at the lead's prompt, for example:

```text
Ask the researcher teammate to shut down
```